A museum audio-guide companion calls Claude Opus 5.5 on Microsoft Foundry. Its developer wrote an alert that reads one response header to learn whether earlier reasoning was discarded, and on successful calls the alert has stayed silent. She is unsure whether that means all is well.

Silence proves nothing here. The feature involved is preserved thinking, which checks each replayed `thinking` block against the conversation that produced it. The diagnosis header names the cause of the first failing block, but whether it is forwarded on a 200 response is up to the platform. On every cloud platform (Amazon Bedrock, Claude Platform on AWS, Google Cloud, Microsoft Foundry), the API response is the only place the result is visible. Where the platform offers the check's controls, she can replay test conversations with `drop_block`, record each response's `input_transformations`, and look for `prefix_binding_mismatch` entries, which mark history edits.